**Q: I edited the edgartools skill in the research-desk workshop. What's the request to publish a new version?**

Act 4 of this Claude Managed Agents workshop, in Anthropic's cwc-workshops repository, uses a multipart `curl` POST to the skill's `versions` endpoint, reading the skill id from `desk.json`:

```bash
curl -sS -X POST "https://api.anthropic.com/v1/skills/$(jq -r .skill_id desk.json)/versions" \
  -H "x-api-key: $ANTHROPIC_API_KEY" \
  -H "anthropic-version: 2023-06-01" \
  -H "anthropic-beta: skills-2025-10-02" \
  -F "files[]=@skills/edgartools/SKILL.md;filename=edgartools-sec-data/SKILL.md"
```

Watch the folder in the `filename` part: the upload folder name must match the `name` in SKILL.md, which here is `edgartools-sec-data`, even though the local file lives at `skills/edgartools/SKILL.md`. Three headers accompany the upload, namely `x-api-key`, `anthropic-version: 2023-06-01` and `anthropic-beta: skills-2025-10-02`.